After signing once, does a contributor's agreement reach next year's patches too? Hana, a graduate student who plans to send documentation edits over several semesters, asked this before her first pull request to claude-tag-plugins. She also wanted to know what the company promises in exchange.

The Individual Contributor License Agreement (CLA) v2.2 for claude-tag-plugins answers both questions in one paragraph. The terms she accepts apply to her Contributions "(present and future)" submitted to Anthropic, so her later edits fall under the same terms as her first.

In return, Anthropic commits that it shall not use her Contributions in a way that is contrary to the public benefit or inconsistent with its bylaws. The bylaws that count are the ones in effect at the time of the Contribution.